An engineering manager at an insurer has three complaints: some "wrong" agent answers look right, nobody remembers which build produced last week's score, and the testing bill keeps growing.

Anthropic's forward deployed engineers cover all three in their December 2026 guidance on hillclimbing, the iterative refinement of agent instructions against evals. They say they often fix the ground-truth labels as well as the agent; a reviewer might have labeled a claim "approve" that the agent correctly denied because the policy was updated last quarter. They recommend versioned releases, which record which version produced which result. On cost, each round runs every case plus the graders, and long agent runs add up quickly. Teams may set a budget and stop rule before starting, use a smaller subset of cases for quick checks outside the hillclimb loop, and save full runs for changes worth confirming.